**Q: Got `max_iterations_reached`, then the agent took another turn. Is it being graded again?**

No. In Claude Managed Agents on Amazon Bedrock (beta), `max_iterations_reached` is one of the verdicts in the `result` field of a `span.outcome_evaluation_end` event, which closes an outcome evaluation cycle. It means that the evaluation budget was exhausted while the criteria were still unmet.

The turn you saw is expected: one final acknowledgment turn follows this verdict before the session goes idle. No further evaluation runs after it, because the verdict is terminal. Compare `needs_revision`, where the criteria are also unmet but another revision cycle follows, and `satisfied`, where the criteria were met and the session goes idle.